Two engineers at a logistics firm disagree about how to build their scheduling tools. Priya needs a nightly job that books the same kind of call in the same way on every run. Tomás wants staff to type a plain request such as "move my afternoon call" and have an AI agent handle it.

The Meeting Automation guide in the Zoom plugin, a partner-built Claude plugin in Anthropic's knowledge-work-plugins repository, decides this by the primary goal. When the goal is deterministic backend automation, it says to stay on the Zoom REST API, covered by the `zoom-rest-api` skill, which it lists as primary. When the goal is AI-agent tool invocation, for example natural-language meeting management, it says to route to `zoom-mcp` instead, the optional alternative for AI-driven tool workflows.

Under that rule, Priya's nightly job belongs on `zoom-rest-api`, and Tomás's agent belongs on `zoom-mcp`.